Suppose a security team has been approved for Anthropic's Cyber Verification Program, one of the programs that give approved organizations more access, and the team reaches Claude through a cloud provider. Nothing tells Anthropic that the calling account belongs to the approved organization. The organization closes that gap by proving that it administers the AWS account, Google Cloud project, or Azure subscription, so that its programs can apply in that place. An account with this proof is called a linked cloud account.